An operations engineer at a design agency knows that a Claude Tag Bundle is attached to a Slack channel belonging to a client company. When he pulls the Bundle's attachments through the Claude API, that channel is missing, and he suspects a bug in his script.

His script is fine. The beta List Bundle Targets endpoint, `GET /v1/organizations/claude_tag/bundles/{bundle_id}/targets`, reports Bundle Targets, which are the Slack channels and Slack workspaces a Bundle is attached to, and it reports only those that the organization owns. When a Bundle is attached to anything else, no Bundle Target exists for that attachment, so there is nothing for the list to return. The engineer should read the result as the attachments to his agency's own channels and workspaces, not as every place the Bundle is attached.